**I changed our label list and now plugin tools are blocked too. Related?**

*Odd one. I edited `sensitivityLabels` on our local Microsoft 365 connector entry in Claude Desktop on 3P. The connector vanished from settings, and tools from plugins that have nothing to do with Microsoft stopped working as well.*

The two are probably related. Claude Desktop rejects the connector's entry during configuration parsing when its `sensitivityLabels` list isn't valid, which removes the connector from settings. There is a second effect: if that entry was the only entry in `managedMcpServers`, the app also blocks the tools of every plugin's MCP servers until you fix the list. Check whether the entry stands alone in `managedMcpServers`, find the line naming the dropped entry in the app's main log, `main.log`, and correct the label list.